**Briefing: why Medallion was comfortable rolling out Claude Tag**

*Background.* Medallion uses Claude Tag (beta), which puts Claude in Slack as a teammate, to answer engineers' questions about payer rules. As of Anthropic's September 14, 2026 article on healthcare customers, Claude Tag was not yet covered by Anthropic's Business Associate Agreement, and the healthcare organizations described there used it in channels and with connectors that never touch protected health information (PHI).

Medallion's CTO, Armaan Sarkar, pointed to three things that made the company comfortable with the rollout: picking the right PHI-free workstreams, expert review, and automated validation.

*PHI-free workstreams.* Claude Tag operates at the policy level at Medallion. The questions it handles are about payer rules and process. They are not about individual patients or providers, and this keeps the workstream free of PHI.

*Expert review.* Claude Tag does not answer alone. Medallion's in-house experts provide oversight and corrections, and each exchange takes place in a Slack channel that anyone at the company can audit.

*Automated validation.* The outputs get checked downstream. Medallion's systems use the payer policies to take actions, and those actions are audited and validated on their own.

The three measures apply at different points: the first limits which questions Claude Tag is asked, the second covers the answers it gives in Slack, and the third covers what Medallion's systems later do with the policies.